**Revising a permission policy without a new agent version**

Revising a tool's permission policy, swapping an MCP server or editing a domain filter for a session already under way does not require a new version of the agent. Wait for the session to be `idle` with every workflow run ended, then update it. The effect stays inside that session and never reaches the agent it was created from. In the Claude Managed Agents beta, the fields that accept these changes are the session's `agent.tools` and `agent.mcp_servers`.